When the Zoom client loads a Zoom App, it loads a URL that appears in Zoom Marketplace under the app's Basic Information, as the Development URL / Home URL. The partner-built Zoom plugin for Claude, found in the knowledge-work-plugins GitHub repository, covers this in its Zoom Apps SDK reference. It treats the setting as usually required and gives the environment variable that holds it the name `ZOOM_APP_URL`.